**Six thread event types on `/v1/sessions/{session_id}/events/stream`**

`/v1/sessions/{session_id}/events/stream` is the session-level stream of Claude Managed Agents (beta), also called the primary thread. In a multiagent session, where each agent works in its own session thread, it surfaces multiagent activity through six event types. Four concern a thread's lifecycle: `session.thread_created`, `session.thread_status_running`, `session.thread_status_idle` and `session.thread_status_terminated`. Two concern messages between threads: `agent.thread_message_received` and `agent.thread_message_sent`.